An IAM role is the identity that Terraform must run as when the Anthropic Terraform provider (beta) has `platform = "bedrock"`, the setting for Claude Managed Agents on Amazon Bedrock. An IAM user is the wrong kind of identity there. The environment matters too, because the provider stops if `AWS_BEARER_TOKEN_BEDROCK` is set. Clear it first:

```bash
unset AWS_BEARER_TOKEN_BEDROCK
```